This `request` script is an example request hook for Claude Code's self-hosted Agent Proxy. It blocks `DELETE` requests to `git.example.com` or to any IPv4 address with exit code 2, and passes everything else on with exit code 0. It assumes that `SELF_HOSTED_AGENT_PROXY_STRIP_HEADERS` names the override headers `X-HTTP-Method*`, `X-Method-Override`, `X-Original-*`, and `X-Rewrite-URL`, since a server can use a method or path named in such a header.

```sh
#!/bin/sh
read -r method target _ || exit 1
host=${target#*://}
host=${host%%[:/]*}
case "$host" in
git.example.com) ;;
*[!0-9.]*) exit 0 ;;
esac
if [ "$method" = DELETE ]; then
  echo "deletes are blocked by our proxy rules" >&2
  exit 2
fi
exit 0
```